**Questions and Answers: Wedia Group's Use of Claude**

Wedia Group provides digital asset management (DAM) software, which organizes images and videos for search, and it uses Claude to describe images. These answers draw on Anthropic's case study of the company and on statements by Olivier Grenet, Wedia's CTO and co-founder.

**How much tagging time did Wedia save?**
The case study reports that the time to generate metadata, the descriptive tags attached to images, fell by 90%. It also reports that image descriptions became significantly more accurate and detailed.

**What does that detail look like?**
For automotive clients, Claude on Wedia's platform names a truck's model, color, features and positioning. Grenet recalled customers saying, "Great, you're telling me there are trucks in my images. I produce trucks, I'm aware of that. What interests me are the details like models, colors, and positioning."

**Why did Wedia partner with Anthropic?**
Grenet cited privacy, which he called paramount to Wedia and its clients. Another language model provider had said images would stay private, but its vague communication left Wedia unable to reassure customers about data security. He added, "With Anthropic and Amazon Bedrock's privacy-centric architecture and transparent approach, we trust there are no data leaks, and can communicate that trust to our clients."

**Who benefits, in Grenet's view?**
He pointed to creatives and marketers, who get AI power through an intuitive experience they can trust. Clients, he said, do in seconds what once took hours.

**What did Wedia plan next?**
The company intended to use Claude for social media content, AI-assisted creative collaboration tools and more intuitive, conversational search, so that creative professionals could spend their time on higher-value tasks.